A backend developer at a media company wrote a small proxy that accepts a prompt and returns the finished answer in one piece. His manager asks whether the staff's desktop Claude app could run through it, and he needs to know what the proxy must support first.

Claude Desktop on third-party (3P) accepts a self-hosted LLM gateway, meaning a server that forwards model requests to the provider serving Claude models, but only one that implements the Anthropic Messages API. The required endpoint is `POST /v1/messages`, and it has to handle two things: streaming and tool use. A proxy that only returns complete text replies falls short, so the developer has to add both capabilities before connecting the app. Two other endpoints, `GET /v1/models` and `GET /api/oauth/usage`, are optional and can be left out.